**Q: Before wiring document generation into our backend, I'd like to ask the Claude API itself which Skills Anthropic provides. Is there a filter for that?**

There is. Agent Skills are packages of specialized expertise that Claude can use, and the Skills API lists them. Pass `source="anthropic"` to get every Anthropic-managed Skill. In the Python SDK, with `client` already set up:

```python
skills = client.skills.list(source="anthropic")
```

Four Skills come back: `pptx` for PowerPoint, `xlsx` for Excel, `docx` for Word, and `pdf` for PDF. Running this check first tells you what is available before you name a Skill in a request. The call returns metadata for each Skill, meaning its name and description.